**The `zoom-mcp` skill and the servers it describes**

The partner-built Zoom plugin for Claude, kept in the GitHub repository anthropics/knowledge-work-plugins, includes a skill named `zoom-mcp`. It offers guidance on the plugin's bundled Zoom MCP connectors, the server definitions through which Claude calls Zoom tools. The skill applies when someone is planning or troubleshooting tool-based access to meetings, recordings, meeting assets or transcripts. Its front matter sets `user-invocable: false`. The intended route runs through `design-mcp-workflow` or `setup-zoom-mcp` first, and then to `zoom-mcp` for tool-surface details, auth expectations and MCP-specific constraints.

At the center of the skill is Zoom's hosted MCP server at `mcp-us.zoom.us`, which the plugin bundles. That server gives AI agents three kinds of access: semantic meeting search, retrieval of meeting-linked assets, and retrieval of recording resources. The skill lists four current tool names for it:

- `get_meeting_assets`
- `search_meetings`
- `get_recording_resource`
- `recordings_list`

An MCP client may show these names with a server prefix in its interface, as in `zoom-mcp:recordings_list`. The skill treats the raw names, without the prefix, as authoritative.

Two neighboring Zoom products sit outside this main server. Zoom Docs have their own bundled server, `zoom-docs-mcp` at `mcp.zoom.us`, purpose-built for creating and retrieving Docs, and the skill sends Docs-specific MCP work there. Whiteboard is likewise a distinct surface: the Zoom MCP endpoint and the Whiteboard MCP endpoint are separate, so Whiteboard-specific requests go to the dedicated `zoom-mcp/whiteboard` skill.